**Troubleshooting: edited history, but no preserved-thinking error**

Preserved thinking is the Claude check that ties each thinking block to the conversation before it. A request field that takes `drop_block` or `error` opts a request into enforcement. The symptoms below appear when that field is left unset or when results are hard to see.

**We rewrite earlier turns and see neither dropped blocks nor a 400.** With the field unset, that outcome is possible, and it does not prove the history is clean. The exceptions are models where enforcement is the default: the 5.6 models, Claude Fable 5.2, Claude Mythos 5.2, and Claude Mythos 5.1 on the Claude API, Vertex and Foundry. There, a request with only the beta header still receives the 400.

**We want to find the edits without altering behavior.** Where enforcement is not the default, send the header alone. Responses then carry `thinking_mismatch_allowed` entries, which record mismatches and leave the model's input intact. This pass is worth running in production before a `drop_block` replay, though `drop_block` would remove at least as much as these entries show.

**Our batch items all succeed.** The Message Batches API does not fail an item on this check while the field is unset. It drops the failing blocks or, on some models, can let them through, and no diagnosis header is sent. To make such items fail, set `"error"` explicitly.

**The diagnosis header is missing on a cloud platform.** That header names the cause of the first failing block. Amazon Bedrock, Claude Platform on AWS, Google Cloud and Microsoft Foundry all run the check, but each platform decides whether to forward the header on a 200. On any platform, the response is the only place to see the result.